**Varying effort turn by turn in a cached conversation**

A support bot on Claude Fable 5.2 might want light thinking for greetings and deeper thinking for troubleshooting, all inside one long cached conversation. Editing `output_config.effort` between requests is the approach to retire here, because a different route makes the adjustment without losing prompt cache hits. That route is a `role: "system"` message carrying the new level, known as per-message effort. It is a beta feature, offered on some platforms and not others.